**Passing valid join parameters to the Zoom Meeting SDK on Windows**

Joining a meeting through the Zoom Meeting SDK for Windows calls for a correct `UINT64` meeting number, a valid password and a non-empty `userName`. Strings must also be converted properly to `wchar_t*`, which can be done by holding a `std::wstring` and passing its `c_str()`:

```cpp
std::wstring userName = L"Bot User";
params.userName = userName.c_str();
```

Invalid join parameters make `Join` return `SDKERR_INVALID_PARAMETER`, a runtime error described in the Windows reference of the Zoom plugin in Anthropic's knowledge-work-plugins repository.